# Review: a proposed set of Claude Code permission rules

The change under review adds these rules:

```text
deny:   Bash(aws *)
allow:  Bash(aws s3 ls)
deny:   Bash(rm *)
deny:   EndConversation
```

The author also asks whether a plain `Bash` deny rule would be a simpler replacement for the scoped ones.

**The `aws` pair won't work as intended.** Claude Code has three rule kinds: allow skips manual approval, ask prompts for confirmation, and deny blocks the tool. It checks deny first, then ask, then allow, and the first match decides. Being more specific doesn't move a rule forward. The command `aws s3 ls` matches `Bash(aws *)` at the deny stage, so it is blocked and the allow rule has no effect. Changing the broad rule from deny to ask doesn't free the command completely either, because a matching ask rule still prompts when a narrower allow rule covers the same call.

**`Bash(rm *)` is fine.** A scoped deny rule keeps the Bash tool available and blocks matching calls at the moment Claude attempts them.

**A bare `Bash` rule is a much larger change.** A deny rule that names only the tool takes it out of Claude's context, so Claude never sees it. Added during a session, it stops Claude from calling the tool from the next tool call on. Use it only if Claude should have no Bash tool at all.

**The `EndConversation` line doesn't remove that tool here.** It is the one exception to bare-name removal: a deny rule can't remove `EndConversation` while any other tool remains. An ask rule is no substitute, since it never prompts for this tool.